Aiko maintains an MCP (Model Context Protocol) server for a translation agency, and its users reach it from claude.ai chats. To spare her backend, she asks for a status check only every two minutes, and users complain that finished translations arrive late.

Her server answers with MCP tasks, handles that get polled for status, and `pollIntervalMs` sets the gap in milliseconds. In Claude Code cloud sessions and claude.ai chats, checks on a new task can be expected to follow a value from 1000 to 30000. Anything lower can be raised to 1000, and leaving the field out means at most 10 seconds between checks. A value above 30000, such as Aiko's 120000, can be followed exactly as sent, which delays the result. She should send 30000 or less, and allow for checks that slow down as a task gets older.